Changing a listing's list price, shifting a real estate deal from one stage to another (under contract is one of those stages), and archiving or unarchiving it are all operations on the deal itself in TurboOffice. A deal's clients and photos fall into the same group. Claude users who have added the Turbooffice plugin reach these operations through its skill named deal.